Two engineers at a ski-rental company compare notes after setting up a Claude-based booking assistant on their laptops. Both ran `ant auth login` for the first time, yet Anouk answered two questions in the browser and Pavel answered one. Pavel suspects he skipped something.

He didn't. On the first sign-in, the `ant` CLI has you select a workspace, and it asks for an organization beforehand only if you belong to more than one. Anouk is also a member of a former client's organization, while Pavel belongs to just one.

Their choices aren't permanent, since the CLI has authentication options for switching to a different workspace or organization. Those options also cover signing in on a computer with no browser, which Pavel needs for his text-only machine.